**Q: Which role do I give our finance person in Claude for Government? I'm looking for a Billing role, and maybe a Developer role for the engineers.**

Neither role exists. A Claude for Government organization has exactly three roles:

- **User**: can use the Claude products but has no admin access.
- **Owner**: can access the organization admin portal and manage its users, seats and settings.
- **Primary Owner**: can do everything an Owner can, and can also grant or remove the Primary Owner role and change a Primary Owner's seat tier.

Someone who only needs to work in the Claude products should be a User, and someone who needs to manage users, seats or settings needs at least Owner. Roles do not affect model access or usage, which come from the person's seat tier.